After finding that an edit had landed in a neighboring repository, Lucía wants Claude Code to stop changing files beyond the folders she has opened. On Claude Code v2.1.314 or later, she sets this key:

```json
{
  "permissions": {
    "blockWritesOutsideWorkingDirectories": true
  }
}
```

When `permissions.blockWritesOutsideWorkingDirectories` is `true`, the `Write`, `Edit`, and `NotebookEdit` tools refuse writes outside the working directories, which are the session's primary directory plus any added ones. This applies in every permission mode, including `bypassPermissions`. Some of Claude Code's own files, such as plan files, are exempt.

The key governs those three tools only. It doesn't limit shell commands, MCP tools, or the programs that hooks run. To control where shell commands write, Lucía needs Claude Code's sandboxing as well.